**Keeping the `tool_result` shell after an injection**

A `tool_result` block stays in a Claude API conversation even when its content turns out to be injected instructions, because the matching `tool_use` block needs a result. Swap the content for a short note:

```json
{ "type": "tool_result", "tool_use_id": "toolu_01", "content": "Removed." }
```

On models with preserved thinking, follow that by deleting the `thinking` and `redacted_thinking` blocks that come later, as each can repeat the text. Turns since then might already have acted on the instructions, so check their tool calls and undo whatever needs undoing.